**Troubleshooting: Claude declines or quits early on a long agentic job**

Unexpected refusals, a sharply narrowed scope, or a premature stop with partial output can all come from one cause on models like Claude Opus 5.6: a token allowance that plainly can't cover the request. A multihour coding task given only 20,000 tokens is one such case. When these symptoms begin after the allowance was introduced, the first fix to try is a larger number, ahead of investigating other parameters. The setting to increase is `task_budget` in `output_config`, a beta Messages API feature that uses the `task-budgets-2026-03-13` header.